**How does the RAG cookbook decide whether an answer is right? Is it string matching?**

It uses a second model as a grader. In the end-to-end evaluation of the Claude Cookbook guide "Retrieval augmented generation" (published July 2, 2024), a judge model receives the Generated Answer from the RAG pipeline and the reference Correct Answer, compares them, and returns its verdict in XML:

```xml
<content>
<explanation>...</explanation>
<is_correct>true</is_correct>
</content>
```

The `explanation` tag holds the judge's reasoning, and `is_correct` contains either `true` or `false`. For the recorded run, Claude 3 Haiku wrote the answers and Claude 3.5 Sonnet served as the judge.